Friday's ticket at a bike-share operator reads "move the maintenance agents off the Claude API to our cloud account." The engineer's plan is to change one line in the self-hosted Claude Managed Agents settings, then glance at the agents to verify that their regions are intact.

Two checks belong before that change away from the `anthropic` provider. First, if the settings contain `inference.model_fallback`, which controls whether another Claude model may answer a declined request, remove it. Only `anthropic` accepts that setting.

Second, find the regions that agents pin with `inference_geo` and confirm that the new provider runs there. Glancing afterward won't help: existing agents keep running and still display their region, but the server ignores it without warning. With any provider other than `anthropic`, the server also refuses requests that set `inference_geo`, so code that sends the field needs updating.